To tell when a Claude API beta was released, look at the end of its name. The value `mcp-tunnels-2026-06-22`, sent in the `anthropic-beta` header for the `/v1/tunnels` endpoints, points to June 22, 2026, while `agent-memory-2026-07-22` points to July 22, 2026. Those trailing digits are the date suffix of the typical beta naming pattern, `feature-name-YYYY-MM-DD`, and they give the release year, month and day in that order.